**The Supabase Plugin for Claude Code: What It Contains**

The Claude plugin marketplace lists a plugin named Supabase and identifies it as the official Supabase plugin for Claude Code. It packages two things together: a set of Supabase skills, and access to Supabase through MCP, the Model Context Protocol. The marketplace listing names five areas that this bundle covers: project management, database work, auth, storage, and Postgres best practices.

The plugin links Claude directly to a user's Supabase backend. It supplies over 20 tools for managing Supabase infrastructure, and the user reaches those tools through natural conversation.

The key features named in the listing can be sorted by what they act on. Two concern the database directly: executing SQL queries, and designing tables with migration tracking. A third starts from the database schema and generates TypeScript types from it. At the project level, the plugin creates and manages Supabase projects. For debugging, it retrieves logs, and it also deploys Edge Functions.

One further feature carries a qualifier. The plugin offers database branching for development workflows, and the listing describes that feature as experimental. Database branching is the only item in the plugin's feature list with that label; SQL execution, table design, project management, log retrieval, type generation and Edge Function deployment appear without it.